**Telling Claude to drop an outdated detail**

An event planner switched venues for the spring conference, but Claude keeps mentioning the old hall. She types, "Forget the old venue."

In Claude Desktop 20.12914.0 or later on third-party (3P), where sessions run on the device, that request in a task or a chat lets Claude delete the memory note that holds the detail. Memory notes are the Markdown files in which Claude records what it has learned about a user.

A deleted note can't be restored, and by default the app doesn't ask her to approve the deletion first. An administrator who wants an approval step sets both `Write` and `Edit` to `"ask"` in `builtinToolPolicy`; setting only one of them isn't enough. The request doesn't work in a scheduled task, where Claude can't delete notes.